**The Arctic Frost Theme and Its Colors**

Anthropic's GitHub repository anthropics/skills holds the company's implementation of skills for Claude. A skill is a folder of instructions, scripts, and resources that Claude loads dynamically to improve its performance on a specialized task. One of these skills is theme-factory, and one of its themes is Arctic Frost, defined in the file `skills/theme-factory/themes/arctic-frost.md`. The file describes Arctic Frost as "a cool and crisp winter-inspired theme that conveys clarity, precision, and professionalism."

The palette of Arctic Frost has four colors. Each one has a name, a hexadecimal color code, and an assigned role. Two of the four are blues, Ice Blue (`#d4e4f7`) and Steel Blue (`#4a6fa5`), and the other two are Silver (`#c0c0c0`) and Crisp White (`#fafafa`).

The roles divide the palette into two pairs. The first pair supplies the accents. Steel Blue, `#4a6fa5`, is the primary accent color of the theme, while Silver, `#c0c0c0`, is assigned to metallic accent elements.

The second pair supplies the backgrounds, and each of its colors also has a second job. Ice Blue, `#d4e4f7`, covers light backgrounds and highlights. Crisp White, `#fafafa`, covers clean backgrounds and text. The two blues therefore fall into different pairs: Ice Blue serves as a background and highlight color, and Steel Blue serves as the main accent.